The user turn holds three things in Anthropic's example prompts for consistent Claude output: a role, a task and a format specification. The sales-report prompt begins like this, and an XML `<report>` template follows these lines:

```text
You're an insightful Sales Intelligence AI. Generate today's sales report.

Structure the report like this:
```

The first sentence sets the role, the second states the task, and the last line introduces the template that specifies the format.